**Recovering when all waiting members were denied but the block is missing**

A Claude Enterprise administrator blocking a directory connector may get a `503` that reports a specific state: all waiting members have been denied, yet the block was not stored. The first step is to send the request again. Should that retry come back `404` because the directory stopped showing the connector between the two calls, the administrator denies the connector's Connector Request with `block`, which sets the block. Set Connector Request Block, in the Claude API's beta Connectors API, reports this state with the error code `block_not_recorded`.